**Where the request address comes from when you never typed one**

Without any base URL configured, the beta client for Claude Models on Google Cloud (Anthropic managed) assembles one from the project, location and workspace ID. If you didn't pass a project at client creation, it tries `ANTHROPIC_GOOGLE_CLOUD_PROJECT`, then `GOOGLE_CLOUD_PROJECT`, and finally whatever project Application Default Credentials reports, if that credential type includes one. To supply the address yourself through the environment in place of the derived one, set `ANTHROPIC_GOOGLE_CLOUD_BASE_URL`.